**Effective versus stored settings for Claude Tag Slack workspaces**

By default, listing Claude Tag's Slack workspaces through the beta Claude API returns in `settings` only the values each workspace stores itself. Seeing what actually applies, with the organization's Slack defaults factored in and with every member of `sources` naming the level behind a value, takes one extra query parameter. Such a request returns 503 if a settings level could not be read, instead of resolving against it. The parameter is `include_inherited=true`.

```bash
curl "https://api.anthropic.com/v1/organizations/claude_tag/slack_workspaces?include_inherited=true" \
    -H 'anthropic-version: 2026-10-21' \
    -H 'anthropic-beta: experimental-claude-tag-2026-10-21' \
    -H "Authorization: Bearer $ANTHROPIC_API_KEY"
```